**Bubble Letter Generator: an overview**

Bubble Letter Generator is a plugin listed in the Claude marketplace, where its page offers an "Add to Claude" link. Its job is narrow. It takes text and draws it in bubble letters. Four kinds of input are accepted: a single name, a list of names, a few words, or the alphabet.

From that text, the plugin can make four kinds of design. The first is a colored sign. The second is lettering in graffiti style. The third is a coloring page, with one page for each name. The fourth is a set of letters meant to be cut out and put up on a wall.

The results arrive in three formats. Printing is served by a PDF. A single sign can be delivered as a picture. For cutting machines, Bubble Letter Generator produces an SVG file.

It helps to keep these three lists apart when describing a job. The input is what the letters spell, the design is how they look or how they will be used, and the format is the kind of file that comes back. A request to Bubble Letter Generator can be thought of as one item from each list, such as a name, drawn as a colored sign, delivered as a picture.